**Briefing for a new MCP Working Group Lead**

You now lead a Model Context Protocol (MCP) Working Group (WG), a group that produces concrete deliverables. Your duties below come from SEP-2149, the Final process proposal on group governance created 2025-01-15, which is preserved as accepted and does not track later changes.

Meeting frequency, format and duration are yours to set. There is no required cadence, so match the schedule to the group's current needs and lifecycle stage. A WG approaching a specification release may meet every week, whereas an Interest Group in early exploration may gather monthly or rely mainly on asynchronous work.

The operational load is meant to be shared. You should actively involve WG Members, who are sustained contributors with demonstrated expertise, and Participants, who contribute actively to discussions. Ask them to prepare agendas, take meeting notes and facilitate.

Two channels carry the conversation. Discord `#{name}-wg` (Interest Groups use `#{name}-ig`) handles quick questions and coordination on a best-effort basis. GitHub Discussions holds long-form technical discussion and is triaged weekly. The group can set up its own discussion category there, and you will be granted roles to manage and moderate discussions.

Four dates are fixed: the end of January, April, July and October. At each, post a document in the WG's GitHub Discussions category covering:

- progress against deliverables
- blocked items and escalations
- membership changes
- upcoming priorities
- resource needs

Taking the update to a core maintainer meeting is optional.

You or a Core Maintainer can propose retiring the WG, giving a rationale, and approval must come from a Core Maintainer or Lead Maintainer. Finishing all planned deliverables, or a sustained period without active work, also leads to retirement.